**Why a flagged message's user may have no email address**

In a compliance review item from the Claude API's beta Get Review Item endpoint (`GET /v1/compliance/review/items/{item_id}`), the attributed user's `email_address` can be null. It is set only when that user is currently a member of an organization the API key can read. The user in question may be the person signed in when sending, the user linked to the sending API key, or whoever created a key in a Claude Code Workspace. Such an `actor` has the type `user_actor`.